**Does the B12 plugin's site generator need a full written spec from me first?**

No, a brief description is enough, but you do have to supply one. The `website-generator` skill, called Website Generator, is part of the B12 plugin in the Claude marketplace. It uses AI to create a B12 website from a brief description of your project or business, and providing that description is your part of the job. According to the B12 listing, the skill lets you create "a professional, engaging, and user-friendly website in seconds using AI." That quality and speed claim is the listing's own. Editing a B12 site that is already live is handled by the plugin's other skill, `b12-website-editor`.